**Prompt injection and custom connectors**

Prompt injection is one of the risks that come with remote Model Context Protocol (MCP) servers added to Claude by URL as custom connectors. Claude has built-in protections against it. Being aware of the risk is still among the precautions a user should take before connecting, because a custom connector leads to an unverified service whose tools can read data, change it, and act for the user.